**What if a label on our floor plan is ambiguous and could be either of two machines in our data? Does Claude pick the closer match?**

No. When a label could match two assets, the daily-production-report skill in Claude for Manufacturing tells Claude to propose neither and ask which one it is. This happens while setting up the floor view, a schematic that places each machine's OEE (overall equipment effectiveness) where the machine stands. The floor view is designed to prevent a machine being shown with another machine's OEE because a label was matched by guess or a small label was misread. A related rule covers hard-to-read labels: Claude is told never to propose an asset from a label marked `unsure`.